An IT administrator at a consulting firm has been asked to evaluate a new AI product for her analysts. Before recommending it, she wants to see it handle tasks with several steps, and she needs advice on introducing it to a team.

Both are covered in "The Future of AI at Work: Introducing Cowork," an on-demand webinar from Anthropic. It includes live demos of multi-step workflows, among them research synthesis, document creation and data extraction. She can watch those demos and compare them with what her analysts do each day. The webinar also has a part on how to get started, which gives admins and teams practical guidance on rolling out Cowork, so one session serves both her evaluation and her rollout planning.